**We want to see when each employee last used Claude. Is there a field for that? I can't find one in our response.**

The field is `last_activity_date`, found on rows from the Claude API's List User Activity endpoint (`GET /v1/organizations/analytics/users`), which needs a Claude Enterprise plan and an API key with the `read:analytics` scope. It holds the most recent UTC day, formatted YYYY-MM-DD, on which the user had any counted activity.

Two limits matter. The date is confined to the window you requested, so it is not an all-time "last seen" value. The field is also optional: while last-activity reporting is not enabled for your organization, it is left out of the response altogether, which would explain why you don't see it. Write your parser so that it tolerates the key being absent.